Whenever a furniture retailer redeploys its backend, the proxy cuts open connections, and a few shoppers see the interior-design chatbot's answer stop mid-sentence. The developer can't tell whether the server finished that turn.

The bot runs on message threads, a Claude Messages API beta (header `message-threads-2026-08-12` on every request) where a continue request sends only new messages plus the previous response's `id`. When a streamed continue request drops before the `message_stop` event, the first step is to send the identical continue request again, with the same `previous_message_id` and the same messages.

The retry may come back as a 400 with `thread_already_continued` or `thread_continue_in_flight`. In either case, replay: take the full conversation from the app's own copy and send it with `system`, `tools` and `"thread": {"type": "create"}`. Both errors arrive before the model runs, so they use no tokens.